A media company on Claude Enterprise has a release script that alerts a channel when a plugin's content scan finds exposed credentials. It compares the scan reason with `credential-exposure`. After a developer removed a beta header from the request, the alert stopped firing.

The spelling of the value changed. In the Plugins API, out of beta since December 14, 2026, the format of `content_scan.reason` depends on whether the request sends the `ce-plugins-2026-09-01` beta header:

```
without the header: credential_exposure
with the header:    credential-exposure
```

Requests without the header get underscores in place of hyphens. SDK and `ant` CLI releases that send the header get hyphens.

The script should now compare with `credential_exposure`, or accept both spellings if some callers still send the header. The same change can arrive through an upgrade, so code that compares these values needs checking before the SDK or `ant` version moves.